**Getting a waiting subagent to read your message now**

A Claude Code fork or subagent may be waiting on a long shell command or another subagent when you need to redirect it. From its open transcript, on v2.1.286 or newer, you can deliver a message ahead of that work's completion. Work that is able to move to the background goes there and continues running. The message does wait if the agent is writing a response or if the pending work can't be backgrounded, and the agent reads it afterward. Send it with `Ctrl+Enter` or `Ctrl+X Ctrl+S`.